**What a Managed Agents deployment run records**

A deployment run in Managed Agents, represented in the beta Claude API by the `BetaManagedAgentsDeploymentRun` object, records whether creating a session succeeded or failed for one deployment execution. Its coverage of the session ends there. The object does no session lifecycle tracking, so reading it through Get Deployment Run shows the creation outcome and does not follow the session afterward.